A freelance developer had a prototype agent working on his laptop, and a client had asked what it would take to run it for real, with many users. He wanted a talk that dealt with deployment basics and also offered some view of where the underlying infrastructure was heading.

One session at Anthropic's Code w/ Claude 2026 fit both needs. Titled "How to get to production faster with Claude Managed Agents", it covered the fundamentals of building and deploying a production-grade agent at scale. It also featured industry leaders speaking on the future of agentic infrastructure. Managed Agents is a product on the Claude Platform that, by Anthropic's description of the session, handles secure infrastructure, state management, permissioning and the agent-loop rework that model upgrades used to require. The session's page on claude.com offers a recording, so he could watch it after the event.